**How does Claude Code's auto mode check what a subagent sends back to the main agent?**

Since Claude Code 2.1.271, a subagent in auto mode reports back to its caller through a dedicated hand-back call, and the safety classifier reviews that call. Before this release the approach was different: the subagent's last message was reviewed after the fact. The change moves the review from a look back at the final message to a specific call whose job is to deliver the subagent's report to whichever agent called it. This behavior was introduced as a change to auto mode specifically.